The morning after an update, employees at a consulting firm report that the company's plugins are gone from Claude Desktop. The administrator checks the configuration and sees that the plugin address he set long ago is still there, unchanged.

The firm runs a third-party (3P) deployment, and Claude Desktop v4.23118.0 (2026-11-05) removed `organizationPluginsUrl` as a breaking change. Plugins that this key installed no longer load, even where the key is still set, so finding it in the configuration doesn't mean it works. The replacement route is `allowedPluginMarketplaces`. He lists which of the old plugins people still need and offers each of them through `allowedPluginMarketplaces`.